The author of an open source developer tool has patched his own copy of the Model Context Protocol (MCP) to add a capability his users need. He would like the idea to become part of the standard itself instead of living in his private workaround.

Any proposed change to the MCP specification must be submitted as a Specification Enhancement Proposal, or SEP. SEPs are the project's primary mechanism for three jobs: putting forward major new features, gathering input from the community, and recording design decisions. His capability is a change to the specification, so a SEP is the required route.

Before writing, he reads the SEP Guidelines, which set out the complete SEP process, the format a proposal must follow and the status workflow a proposal moves through.